# Worked example: three endings for the Henderson prep

An advisor runs `/pre-meeting`, the client review prep skill in Anthropic's Claude for Financial Advisors plugin, for the Henderson family. In every ending below, the skill has Claude begin its reply with the file's own Executive Summary rather than a new one for chat, and leave the tables in the file. What follows depends on whether a portfolio was saved in the analytics platform.

**Ending one: the save happened.** Without being asked, Claude is to report the write just before the closing options, in the advisor's terms rather than the tool's. The skill's sample wording is:

> "Along the way, in order to generate these materials, I created the Henderson Family — Pre-Meeting 2026-09-25 portfolio for you in [system]."

The name and location let the advisor find the portfolio later, which matters because the plugin has no tool that deletes it. Each created or renamed item gets one short line, only real writes are listed, and the line is never softened into asking whether the write was alright.

**Ending two: the advisor did not agree to the save.** A verbatim line takes the place of the write report. It says the platform's risk and stress-test analytics aren't in this prep because they run only on a saved portfolio, "and nothing was saved there without your OK."

**Ending three: the security search failed.** The replacement line says the analytics are absent because "its security search failed, so no position could be keyed and nothing was saved."

In endings two and three, that line is all Claude says on the matter, with no invitation to reconsider. The further analytics reads are left off the menu, because the skill offers only what the run can deliver. The same holds when no analytics platform is connected.